**Why a Claude Code cloud session has no git status snapshot**

A Claude Code session running in the cloud starts without the summary of branches, `user.name`, `git status` output, and recent commits that is called the git status snapshot. This is expected behavior and not a configuration mistake. The key that ordinarily controls the snapshot is `includeGitInstructions`, but leaving it at its default or explicitly writing `true` won't bring the snapshot into a cloud session, since those sessions always go without it.